**Why a host is refused for a WebSocket watch**

A Claude Code background watch on a WebSocket, run by the Monitor tool, can be denied because of the host it targets. One cause is that the host falls outside the managed allowlist, which matters when managed settings have `allowManagedDomainsOnly` set. Another cause is that the host appears on the denied list, which is the setting `sandbox.network.deniedDomains`.